**Q: Which CFR parts does the clinical-trial-protocol skill cite for drugs and biologics?**

A: The drug/biologics resource table in the skill's research reference (anthropics/healthcare repository, Step 2.2) pairs four FDA regulations with their subjects. For IND (Investigational New Drug) requirements and regulations it lists 21 CFR 312. NDA (New Drug Application) regulations are at 21 CFR 314, and BLA (Biologics License Application) regulations are at 21 CFR 601. Manufacturing requirements map to 21 CFR 210-211, labeled cGMP. Each entry sits in its own category of the table (IND Process, NDA Pathway, BLA Pathway and Manufacturing) with a link to the regulation. This part of the skill applies only when the intervention is a drug or biologic.